Each Monday, an IT generalist at a bike-share operator combs through Slack for public channels where someone added Claude without asking. The cleanup never ends, because any member can invite Claude to a public channel.

The Claude Tag API, a beta for Claude Enterprise organizations only, supports an allowlist instead. Claude Tag settings decide whether Claude is on in Slack, and the pattern has two halves:

1. Turn Claude on in every approved channel by setting it up with `enabled` set to `true`.
2. Make Claude off by default, so that all other channels inherit the off state.

Keep that order. Switching off the default turns Claude off in channels that are in use, so the dispatch and repair channels need their own `true` first. The change also silences group direct messages, and it might turn Claude off in an approved channel shared across a Slack Enterprise Grid.